**We fetch our tools from an MCP server on each request and pass them straight through. That's not editing history, is it? Model is Claude Opus 5.5.**

It can be. For preserved thinking on Claude Opus 5.5, each `thinking` block's `signature` records the set of `tools` in the conversation that produced it. An MCP tool list that isn't pinned can change between two requests of one conversation, and then the Claude API sees a different tool set even though your code never rewrote anything. That counts as an indirect edit, so your harness is in scope for a preserved-thinking migration. Reordering the `tools` array alone is harmless. Adding or withdrawing a tool mid-conversation has an append-only form: `tool_addition` or `tool_removal`, with the entry left in `tools`.